**Q: Am I right that a design patent gets narrower when lots of similar designs already existed? And does the ip-legal infringement-triage skill account for that?**

Yes to both. The `infringement-triage` skill in Anthropic's ip-legal plugin (claude-for-legal repository) describes the ordinary-observer test, the infringement test for design patents, as a comparison test. The hypothetical observer is "familiar with the prior art," meaning the earlier designs in the field. As that field becomes more crowded, the scope of the patented design narrows. Because the comparison depends on what came before, the skill tells Claude to flag the prior-art landscape in its design patent output: which prior art is known, and which is missing. The result is a flag for attorney review and does not decide infringement.